Organism, genome, data type, pipeline, sample count and download size are the six items a user sees summarized before committing to a public sequencing study. The stage that precedes this summary queries NCBI/SRA, retrieves metadata, detects which organism was studied and identifies the type of data. That stage is the first one in the GEO/SRA data acquisition workflow of the nextflow-development skill, found in Anthropic's bio-research plugin.